**Normalized matching of `mcp_server_url`**

In Claude Managed Agents, a vault credential's `mcp_server_url` is matched to an MCP (Model Context Protocol) server's URL after normalization, not byte for byte. Normalization lowercases the scheme and the host, strips default ports, and strips trailing slashes. As a result, three cosmetic differences are harmless: host casing, an explicitly written default port, and a trailing slash. A credential keyed to `https://mcp.linear.app/mcp/` still matches a server declared as `https://mcp.linear.app/mcp`.